Release checklists and coding how-tos for a carpooling app already sit in the project's `.claude/skills` folder, packaged as skills for the agent. A script reads them out and pastes them into every prompt, and the pasted copies drift from what is committed.

Mounting the project with a `github_repository` resource in Claude Managed Agents removes the need for that script. Skills stored in the repository's root `.claude/skills` directory load automatically when the repository is mounted.

Three conditions apply. The directory must be at the repository root. The loading works in cloud sandboxes only. Discovery happens once per session and uses the repository state checked out at session start, so the branch or commit chosen with `checkout` determines which skills appear. A skill added after the session has started is discovered by a later session whose checkout includes it.